**`image.dispatcherDigest` and `image.sandboxDigest`**

`image.dispatcherDigest` and `image.sandboxDigest` are values of the Helm chart for self-hosted Claude Managed Agents sandboxes. They take the digests of the `cma-dispatcher` and `cma-sandbox` images, so that the cluster pulls exactly the images a release names. Digests are the reliable reference because a registry tag can be moved and a digest cannot. Both the release notes and the release's `sandboxes_X.Y.Z_checksums.txt` list them. A cluster that admits images by policy can allow precisely those two digests.